**A Claude Code hook fails and blocks nothing on macOS or Linux**

If a validation hook on a Claude Code subagent fails rather than stopping the commands it was written to catch, check whether the script named in the hook's `command` field is executable. On macOS and Linux, a script that lacks that permission causes exactly this outcome. For a script that screens SQL queries from a `PreToolUse` hook, the fix is to run `chmod +x` on it:

```bash
chmod +x ./scripts/validate-readonly-query.sh
```